**Our script counts up 1, 2, 3 to build version IDs when downloading Code Artifact versions with the Compliance API. Is that the right way to get them?**

It isn't. For Download Code Artifact Version Content (`GET /v1/compliance/apps/code/artifacts/{artifact_id}/versions/{version_id}`), the `version_id` path parameter is an opaque string, meaning your code shouldn't build it or read meaning into it. Take each identifier from the Artifact's `versions` list and pass it through unchanged.

Identifiers you saved earlier can also go stale. Older versions are dropped as new ones are published, and asking for a version that is no longer kept returns `404`. When that happens, list the Artifact's versions again and use an identifier from the fresh list.